Two edits to the same JSON schema can have different costs on Claude Fable 5.1. In one, a developer clarifies the wording of a field's `description` and touches nothing else, and the compiled grammar stays cached. In the other, the developer adds a new field, which alters the schema's structure and invalidates the cached grammar. The Claude API's rule for this, called cache invalidation in structured outputs, works the same way on all Claude 5.5 and earlier models.